**Timeline: a Slack thread becomes a customer document in about 45 minutes**

Anthropic's article of August 28, 2026, "How Anthropic employees use Claude Tag," recounts this sequence. Claude Tag lets people tag @Claude in a Slack thread and receive results there.

**Before the first ask.** During a feature launch, a sales rep requested non-technical collateral explaining the feature to customers and prospects. The thread grew past 15 messages.

**The first ask.** Hema Thanki of Anthropic's product marketing team wrote: "@Claude, go through this Slack thread and come up with a one pager that [the requester] is asking for."

**About two minutes later.** Claude produced a two-page draft. It covered what the feature does in plain terms, the business case, what implementation involves, and an appendix with more detailed information.

**The accuracy check.** Thanki asked, "@Claude, is everything in this doc factual and correct?" Claude separated the claims verified against public documentation from those that were its own framing, and flagged the latter for product-lead sign-off.

**New sources.** She supplied two official resources, and Claude rewrote one section to match their approved wording.

**A correction.** Thanki noticed that the truncated thread had skewed the framing, so she pasted in the fuller context.

**About 45 minutes after the first ask.** After four versions in total, she shared the document with the feature's product lead for review.

The article says that her time went to challenging accuracy, supplying sources, and deciding what to include, all tasks requiring human judgment, instead of hours of researching and drafting.